**Half of our team codes in Cursor and the rest use Claude Code. I found Pathmode in the Claude marketplace, so I assume it only works with Claude Code. Is that right?**

No, it is not limited to Claude Code. The Pathmode MCP Server connects Claude Code, Cursor and other AI agents to a product team's Intent Layer, Pathmode's term for what supplies agents with specifications, dependency analysis and workspace strategy context. Both of your tools are named explicitly in the Pathmode listing. The listing also states the purpose of the connection: agents receive this material so that they "build the right thing, not just any thing." That aim is the listing's own claim about the product.